SDK maintainers have full autonomy over extension support under SEP-2133, the Final Model Context Protocol proposal created 2025-01-21. They alone are responsible for implementing and maintaining the extensions they choose to support. They are not obliged to implement any extension or to accept an implementation that someone contributes. Supporting extensions is not required for 100% protocol conformance, nor for the SDK conformance tiers that the SEP described as upcoming.